Step 7, Business Impact Summary, of the `/review-contract` skill in the Legal plugin of Anthropic's knowledge-work-plugins repository tells Claude to write a summary with four parts. The overall risk assessment gives a high-level view of the contract's risk profile. The top 3 issues are the most important items to address. The negotiation strategy recommends which issues to lead with and what to concede. Timeline considerations cover any urgency factors affecting the negotiation approach.